**Served retries in Resumable Messages produce fresh output**

A served retry in Resumable Messages (Claude Platform, beta) is a resent resuming request, carrying the same resumption token, that the API answers. Every such retry generates new output. For that reason, an application whose stream failed partway should remove from its display the new output that the failed stream delivered. The API also bills each retry that it serves, and server tools can run again.